**Q: I came across a "legal-clinic" folder in Anthropic's claude-for-legal repo. What is it, and who is it meant for?**

That folder holds Claude for Law School Clinics, a plugin in the GitHub repository anthropics/claude-for-legal. It is built for law school clinics, which are institutions where law students, supervised by clinical professors, provide free legal services to people who can't afford representation. The plugin's README lists immigration, housing, family law, consumer protection, criminal defense and civil rights as the kinds of work these clinics do. Two groups use it: the supervising professor, who configures it for the clinic, and the students, who use its commands to get starting points for case work.